The Airwallex plugin in the Claude marketplace lists five tools for working with billing invoices. Two of them are named for the invoice as a whole (creating and finalizing it), and three are named for its line items (adding, deleting and listing them):

```
create_billing_invoice
add_billing_invoice_line_items
delete_billing_invoice_line_items
list_billing_invoice_line_items
finalize_billing_invoice
```